**`canUseTool` return values (TypeScript Agent SDK)**

The `canUseTool` permission callback of the TypeScript Agent SDK normally returns a `PermissionResult`, which the SDK writes back over its transport as the `control_response`. Returning `null`, which requires Claude Code v2.1.199 or later, makes the SDK skip that write. Use it only when the app has already sent the `control_response` over its own channel, echoing `requestId`. In any other case `null` blocks the tool call indefinitely, since no response is sent and permission prompts don't time out. `sendOwnResponse` below is app code:

```typescript
const canUseTool: CanUseTool = async (toolName, input, { requestId }) => {
  await sendOwnResponse(requestId);
  return null;
};
```